**Saved files that come in two shapes**

A music-lesson booking site archives the signed statements from its Access Transparency log and checks the log with Anthropic's `axt-verify` tool. Comparing the archive, a developer sees one signature on some files and two on others, and wonders whether the tool must be reconfigured.

Both shapes are expected in the transparency log (beta, Compliance API). A checkpoint, the signed statement committing to every entry so far, carries only an ECDSA signature if it was served before February 5, 2027. Checkpoints served from that date have two: one from the ECDSA key and one from the ML-DSA-65 key.

For `axt-verify` users, the added signature requires no action. The tool checks the signatures from whichever keys its release has built in. Teams maintaining their own verifier are the ones with changes to make.